**Enabling raw data access after a Zoom Linux bot has joined**

Access to raw meeting data begins once raw recording is running, and the Meeting SDK Linux guide in the partner-built Zoom plugin puts two conditions in front of it. First, the status delivered to `onMeetingStatusChanged` must be `MEETING_STATUS_INMEETING`. Second, the recording controller returned by `GetMeetingRecordingController()` must answer `SDKERR_SUCCESS` to `CanStartRawRecording()`. With both conditions met, the bot calls `StartRawRecording()`.

```cpp
if (status == MEETING_STATUS_INMEETING) {
    auto* record_ctrl = meeting_service->GetMeetingRecordingController();
    if (record_ctrl->CanStartRawRecording() == SDKERR_SUCCESS) {
        record_ctrl->StartRawRecording();
    }
}
```